`BetaManagedAgentsEnvironmentVariableUpdateParams` is the `auth` shape for updating an environment variable vault credential with the Claude API's beta Update a Credential endpoint. Its `type` is `"environment_variable"`, and it has three optional fields. `secret_value` replaces the stored secret and must be 1 to 4096 characters with no control characters. `injection_location` sets where in a request the secret is substituted. `networking` sets a new networking scope. The credential's `secret_name` is immutable.

```json
{
  "auth": {
    "type": "environment_variable",
    "secret_value": "NEW_SECRET_VALUE"
  }
}
```